A bid priced on the wrong annual volume is useless to the buyer, and out-of-date export files produce exactly that error by understating demand. To guard against it, Claude confirms how fresh the usage and demand exports are before any volume goes to a supplier, and it names the time window behind every figure. This check is required by the `supplier-escape-to-alternate-source` skill in Anthropic's Claude for Manufacturing plugin.